**Q: If I run a property through BiggerPockets inside Claude, what figures come back?**

The deal calculators in the BiggerPockets plugin for Claude return the headline numbers for a deal. Those are monthly cash flow, cap rate (capitalization rate), cash-on-cash ROI (return on investment), NOI (net operating income), maximum allowable offer, and total cash needed. They come from the same calculators that investors use on BiggerPockets.com, such as the buy-and-hold rental, fix-and-flip and wholesale calculators. To get any of these figures you need BiggerPockets Pro or an active free Pro trial, because the deal calculators require one of the two.